**Architecture Decision Record (Example): Feed Consumption for a Nightly Job**

*Context.* Our production Compliance API integration has three open decisions: the way it consumes the Activity Feed, the way its output correlates with our security information and event management (SIEM) system, and the home for long-term copies of activity and content. This record covers only the first. The job runs nightly on workers that keep nothing between runs.

*Options.* The Activity Feed offers two patterns.

- **Window polling** asks periodically for a time range bounded by `created_at.gte` and `created_at.lt`. It suits a pipeline that has a fixed schedule, prefers stateless workers, and can cope with replayed or overlapping windows.
- **Cursor-driven incremental reads** save a cursor from one response and send it with the next request. They suit a pipeline that wants the shortest delay between an activity and its ingestion, wants to skip pages it has already drained, and has durable storage for the cursor between runs.

*Factors that do not separate the options.* The `Activity` objects are identical under either pattern, so the data itself gives no reason to prefer one. Page size is also common to both: `limit` tops out at 5,000 activities for each page. The patterns differ in the state our client persists between calls.

*Decision.* We adopt window polling. The schedule is fixed, the workers are stateless, and our loader accepts seeing a window twice.

*Revisit when.* The decision reopens if ingestion latency becomes a priority and a durable place for a cursor exists. Code that handles `Activity` objects would carry over, since only the persisted state changes.